**Q: Token usage and cost for the Bun Rust port?**

Bun's migration from Zig to Rust, which Jarred Sumner ran with Claude Code, consumed 5.9 billion uncached input tokens and 690 million output tokens. Anthropic's July 16, 2026 article on code migrations puts that at around $165,000 at API pricing, for a port that produced a million lines of code. The same article gives a figure for its other example, Mike Krieger's migration of a Python codebase to 165,000 lines of TypeScript: the main portion of that port used 27 million tokens.